Nomura Research Institute (NRI) has developed a three-phase approach to AI adoption, described in Anthropic's case study on the Japanese consulting and IT solutions firm. Phase one applies AI to individual business operations. Phase two integrates AI with enterprise-wide systems. Phase three develops AI-native applications. The case study says this progression has enabled NRI to deliver measurable improvements to its client base.